A residue on a binder's free surface with a net-hydrophobic exposed neighbourhood can be identified by a score above zero. For each atom in a sphere of 5 Å (or 10 Å), its solvent-accessible area is divided by the maximum side-chain area for that residue type and multiplied by Black & Mould hydrophobicity, with Gly as the zero reference; the products are summed. The highest value and the residues above zero are reported, with the count judged against a positive control or reference proteins, not a fixed threshold. Anthropic's Binder Gauntlet skill (anthropics/life-sciences) calls this its SAP-like score, after Chennamsetty et al. 2009.